Go 1.27, Rust, Java, PHP and C/C++ join Python, Node.js and Ruby in the cloud sandboxes of Claude Managed Agents (beta). Go uses Go modules. Rust is the stable toolchain through rustup, with Cargo. Java is OpenJDK 21, accompanied by Maven and Gradle. PHP is version 8.3, with Composer. C and C++ are compiled by GCC 13 or Clang, and make, CMake and Ninja are installed with them.